**Attaching after an update and removing finished sessions in Claude Code**

Attaching to a background agent after a Claude Code update used to trigger a slow upgrade of the stale session. The July 9, 2026 release, version 2.1.206, moved that upgrade so it ran in the background immediately after the update. For clearing a completed session from the agents view for good, the same version assigned permanent removal to Ctrl+X.